Holding 500,000 batch requests (the parts of a Message Batch) in the processing queue at once, with 4,000 requests per minute, corresponds to the Scale tier on Claude Platform. The Build tier allows 300,000 queued batch requests and 2,000 requests per minute, and the Start tier allows 200,000 and 1,000. On all three tiers, one batch holds at most 100,000 batch requests. These figures are the Message Batches API rate limits.